**Q: I'm an Admin on our Claude Enterprise org and I can't find anywhere to buy more seats. Is something broken?**

Nothing is broken. Admin isn't one of the roles allowed to buy seats. Among the built-in roles on Claude Enterprise plans, only Owner and Primary Owner can purchase seats, and only those two can open Organization settings > Organization and access.

There is one other route. If your organization uses custom roles, a member whose custom role has the Billing permission set to "Can manage" is also able to purchase seats. So either ask an Owner or the Primary Owner to make the purchase, or ask someone who holds a custom role with that Billing setting.